`phone_call_log:read` is a Zoom classic OAuth scope described as "View your call history information," which means it lets an app view the user's own call history. The classic OAuth scopes reference in the Zoom plugin for Claude (anthropics/knowledge-work-plugins) associates it with five APIs: Get user's call history, Get user's call logs, Get call element, Get call history detail and Get call log details.